**Coming from a CRUD mindset, I picture an agent in Claude Managed Agents as a row that gets overwritten on update. Accurate?**

That picture is wrong for agents. Each version of a Managed Agents agent is immutable. An update that changes the agent, such as a new system prompt, creates a new version, and the existing version is not edited. A history of snapshots is the closer comparison.

In the Ruby SDK you can watch it happen, with `agent` being an object returned by `client.beta.agents.create`:

```ruby
updated_agent = client.beta.agents.update(
  agent.id,
  version: agent.version,
  system_: "You are a helpful coding agent. Always write tests."
)
puts "New version: #{updated_agent.version}"
```

To see all of the versions, call `client.beta.agents.versions.list(agent.id)`.